A buyer at an electronics assembler wants a list of purchase orders whose goods are already on the shelves. She searches by the word for that state, and the rows come back showing a two-digit number where she expected the word. She worries that the search matched the wrong orders.

The match is likely correct. Claude for Manufacturing's ERP connector file explains that Infor M3, one of the two ERP systems the plugin connects to, returns status codes either as numbers or as names. Its example is this very case: a purchase order searched with `Put-away` can return `"75"`. For purchase orders, `75` is the code for put away. Because the form of the returned value varies, the file instructs the plugin's skills to key their status logic on the code.